Organizations that are setting up Claude Enterprise for the first time, or that already use Claude for chat and are extending into Claude Code and agentic workflows, are the intended audience for an Anthropic session on what a successful enterprise rollout looks like. Belinda Neal, Anthropic's Managing Director for Financial Services, presents the walkthrough with Dor Fledel, who works in Product at Anthropic. The session is available on demand under the title "Enterprise Readiness: A CISO's Guide to Deploying Claude."